A developer at a travel agency once stopped his agent from following links inside pages it had fetched. Now he wants that restriction gone, so he deletes the single entry and leaves the exclusion list empty. That configuration is rejected.

His agent is an `anthropic_beta_agent` resource in the Anthropic Terraform provider, which describes a Claude Managed Agents agent. The list he emptied is `web_fetch.url_sources.server_tool_results.except.tools`, which names the tools whose results do not contribute fetchable URLs. It must hold between 1 and 128 entries, each with a different name, and an empty list is not accepted. Leaving out no tool's results is expressed with "all":

```terraform
# under tools.agent_toolset_20260401.configs.web_fetch.url_sources
# before
server_tool_results = { except = { tools = [{ name = "web_fetch" }] } }

# after
server_tool_results = { all = {} }
```

Each name in the `except` list must be "web_search" or "web_fetch".